**I'm an Owner on our Team plan, and I'd love for members to skip the login step when they use our custom connector in Claude. Is there a setting for that, and do I have to finish configuring it while I'm adding the connector?**

Look for **Auto-connect** among the sign-in choices in the **Add custom connector** dialog. Where the dialog offers it, members connect to the remote Model Context Protocol (MCP) server without signing in themselves. The option depends on what your dialog shows, so you may not see it.

You don't complete it inside the dialog. Auto-connect is set up after the connector has been added, so add the connector first. The setup instructions are at https://support.claude.com/en/articles/15537633-auto-connect-your-organization-s-apps-to-claude.